**Create Dev box is missing or gray in Claude Desktop**

When the expected create item is absent from **SSH** or **Other machines** in Claude Desktop's environment selector, four things need checking. The key may be in the wrong place, local sessions may be off, `sshHostAllowlist` (the list of approved SSH hosts) may be empty, or the computer may fall short of the version and account requirements. For an item that appears in gray, hovering reveals the cause. A working deployment shows a selectable item that makes a machine and connects to it, titled after the `sshHostCommands` entry, as **Create Dev box** is for an entry named `Dev box`.